# Configuration review: proposed hosts for a Claude Tag AWS SigV4 connector

A teammate proposed this setup for a Claude Tag custom connector:

```
Credential type:   AWS SigV4
Allowed websites:  iam.amazonaws.com
                   ec2.amazonaws.com
                   my-domain.us-east-1.es.amazonaws.com
Note: put real AWS keys in the sandbox so the AWS CLI can sign
```

**`iam.amazonaws.com`: keep.** Agent Proxy, which signs outbound requests for this credential type, accepts hosts with no region for S3 and for a fixed set of services. IAM is in that set, along with STS, Route 53, CloudFront, and Organizations.

**`ec2.amazonaws.com`: replace.** For services outside that set, a region-less hostname can't be signed, and this EC2 host is such a case. Use a host in the `service.region.amazonaws.com` form.

**`my-domain.us-east-1.es.amazonaws.com`: remove.** This OpenSearch domain endpoint puts the region before the service name, a layout Agent Proxy can't sign. If the list grows later, an API Gateway custom domain and a non-AWS API that uses Signature Version 4 are unsupported too.

**The note about keys: drop it.** The sandbox holds no real AWS credentials by design. When Claude uses the AWS CLI or an AWS SDK, the tool signs with placeholder values, and Agent Proxy strips that signature and re-signs with the stored credential before the request goes to AWS. Claude can also call the endpoint with `curl`.

**For testing.** An HTTP 502 whose reason starts with `injection failed ("<connection name>")` tells you that Agent Proxy was unable to sign. Diagnose it as you would an AWS request that fails after a successful sign-in, since stored-key connectors share those causes and fixes.